Sunita, a research programmer, must pack her laptop in ten minutes, but her Claude Code task uses things that exist only on it. Neither option fits yet: Remote Control needs the computer on, and a cloud session, which runs in a cloud VM from a fresh clone, can't reach what stays on the laptop.

The fix depends on what the task needs. If it's code or configuration, she pushes it to the repo and uses a cloud session. If it's a database on the laptop or an interactive sign-in, she has to find a way to leave the computer on.

When work is already under way in a terminal and the computer has to close, she pushes what's done, starts a new cloud session, and describes what's left.